A newly promoted engineering manager at a university's IT department has inherited a long list of checklists, handoffs and recurring reports. He would like one practical thing to do with that list.

Fiona Fung, Director of Engineering for Claude Code and Claude Cowork, ended her Code w/ Claude SF 2026 talk on running an AI-native engineering org with a prompt for engineering leaders in his position: "what's one piece of your engineering workflow that you might consider automating or even dropping altogether?" The question asks for a single item and allows two outcomes, automation or removal. Fung had given an example of each. She moved a morning summary of customer feedback channels from a manual ritual to something Claude runs automatically in the background, and a team she was once on canceled a weekly review nobody needed. The manager can choose one entry and decide which outcome fits it.